At a media company on Claude Enterprise, the creative director worries that an enthusiastic intern could push an experimental color scheme out as the house style, or remove the approved one. So far she has relied on a pinned message asking people not to touch anything.

Her concern involves design systems in Claude Design, the brand setups that projects in the organization use. Any member who has Claude Design access can create and edit design systems, and that includes the intern if he has access. The Enterprise plan adds restrictions for three actions. An admin can limit who can publish design systems, who can set the organization default, and who can delete design systems. The director can ask her admin to reserve those three actions for her design leads, which replaces the pinned message with an actual control.